**Questions and answers for VS Code users of Claude Code 2.1.69 and 2.1.70**

*Where can I see all of my Claude Code sessions?*
Version 2.1.70 placed a spark icon in the VS Code activity bar. It lists all Claude Code sessions, and each one opens as a full editor.

*How do I give feedback on a plan?*
Since 2.1.70, plans have a full markdown document view in VS Code, and you can add comments there to provide feedback.

*Do I need the terminal to manage MCP (Model Context Protocol) servers?*
No. Typing `/mcp` in the chat panel opens the native management dialog added in 2.1.70. It lets you enable or disable servers, reconnect, and manage OAuth authentication.

*Why is bypass permissions mode missing from my permission mode picker?*
From 2.1.69, the picker respects `permissions.disableBypassPermissionsMode` in your effective Claude Code settings, including managed/policy settings. When that setting is `disable`, the mode is hidden from the picker.

*I was using Sonnet 4.5. Why did my model change?*
Claude Code 2.1.69 automatically migrated Sonnet 4.5 users to Sonnet 4.6 if they were on the Pro, Max or Team Premium plan. This was listed as a general Claude Code change and not as a VS Code one.

*What changed about resuming a session?*
Two general changes came in 2.1.69. The `/resume` picker started to show your most recent prompt in place of the first one. In addition, resuming after compaction (the summarizing of a conversation) stopped producing a preamble recap before continuing.